**Q: Is there somewhere I can grab a ready-made scANVI model to annotate my cells, and how would I load it?**

According to the label transfer reference of the scvi-tools skill, in the bio-research plugin of Anthropic's knowledge-work-plugins repository, scvi-tools maintains models on HuggingFace at huggingface.co/scvi-tools. You fetch one with `hf_hub_download` from `huggingface_hub` and load it together with your unannotated data, `adata_query`. The skill's example looks like this:

```python
from huggingface_hub import hf_hub_download

model_path = hf_hub_download(
    repo_id="scvi-tools/example-model",
    filename="model.pt"
)

model = scvi.model.SCANVI.load(model_path, adata=adata_query)
```

The reference adds that many published atlases provide pre-trained models. Its commented example loads one with the same method: `scvi.model.SCANVI.load("atlas_model/", adata=adata_query)`.